"I'm just not good at this," a grant writer tells her colleague after opening Claude, staring at the empty box where messages are typed, and closing it again. She assumes that some people have a knack for AI and she lacks it.

Claude 101, the Claude Academy course about Anthropic's AI assistant Claude, takes a different view. Collaborating with Claude is a skill that can be learned, whether a person is new to AI or already uses it. The course also points out that the empty box is easier to fill when a person already knows what they want to do. The grant writer can therefore settle on a goal before typing, such as getting help with her next proposal. Setting a goal of this kind is one aim of the course's Orientation lesson.